**Q: Is my stream parser dropping events? Claude Mythos 5.2 is dozens of tool calls into a research task and the status notes hardly appear, though the tool calls keep coming.**

**A:** The parser may well be fine. Claude Mythos 5.2 writes fewer progress updates (the short notes that introduce a tool call) in long chains of tool calls, and also at higher effort. One way to get more is to ask for updates in the system prompt.

To rule out a bug, check how you read them. In this Claude API beta, with `display: "updates"` and the `thinking-display-updates-2026-08-18` header, an update streams as `thinking_delta` events, then a `signature_delta`, before the tool call's block opens. Treat a block as an update once one of its deltas has text. A pause of several seconds before an update is normal.